**How does business-pulse wrap up, and what does it suggest next?**

It ends with one line on what the brief covered, then the single most relevant next step and at most two others. Three offers is the maximum for the business-pulse skill in Anthropic's small-business plugin, and Claude never repeats one the owner declined that session. If cash or AR (accounts receivable) flagged red, the suggestion is "who owes me money," which runs `invoice-chase`. Where growth questions dominate, it is "is my marketing working," which runs `growth-pulse`. To make the brief recurring, "Monday brief" runs `/monday-brief` every week.